**Questions and Answers: Automated Discovery in COBOL Codebases**

*Why do organizations need help finding out what their own COBOL does?*
Anthropic's article on COBOL modernization says the knowledge has drained away. The original developers retired years ago and took what they knew with them, documentation did not keep pace with decades of modifications, and COBOL is taught at only a handful of universities. Each year fewer people understand the language.

*What does automated discovery do?*
In the approach Anthropic describes, AI reads the entire codebase. It locates program entry points, follows execution through called subroutines, charts how data flows between modules, and records dependencies that cross hundreds of files. By tracing data from input to output, it can also write descriptions and produce diagrams of processing pipelines.

*What is an implicit dependency?*
It is a relationship between parts of a system that depends on data shared through files, databases or global state. Anthropic's examples are shared data structures, file operations that create coupling between modules, and initialization sequences that affect runtime behavior. Because of how the data is shared, these links do not show up in static analysis.

*Why do implicit dependencies matter?*
Anthropic says they are exactly what makes COBOL modernization risky. Automated discovery matters because it finds these hidden relationships before they cause problems during migration.

*Which tool does Anthropic put forward for this?*
It names Claude Code, its agentic coding tool. Anthropic says Claude Code can automate exploration and analysis, which take most of the effort in such projects. That covers mapping dependencies over thousands of lines, documenting forgotten workflows, identifying risks that would take human analysts months to surface, and supplying the insights teams need for informed decisions.